**Q: I'm consuming the structured NCR records from Claude for Manufacturing. For a location nobody has checked, I should expect `null` in the quantity field, yes?**

No, every entry carries a number. In the ncr-writeup skill's structured nonconformance report (NCR) record, the contract `shared/contracts/ncr.md` requires `qty` (quantity) and `uom` (the part's unit), so an unchecked location is written like this and never as `null`:

```
qty: 0
uom: <the part's unit>
checked: false
```

The `checked` field is what shows that the location was not verified, and `checked: false` does not mean the same as `qty: 0`. If "unknown" ever needs to be representable in the payload itself, the skill treats that as a contract change to be raised with the contract's owner, not as a null emitted quietly.